A translational scientist wants to compare results in his company's lab notebook with what public databases say about the same genes, and he is unsure how Claude should reach each. Anthropic's Claude Science guide gives a rule based on where the answer lives.

Use a connector when it lives in the organization's own systems, such as an ELN (electronic lab notebook), a CTMS or a regulatory document repository, and entitlements matter. Use a scientific data skill when it lives in the public record and the value is in querying it precisely, reproducibly and in combination with other databases.

The guide says most real questions use both, and his does. Claude pulls the internal context through a connector, grounds it against public reference data through a skill, and returns an analysis he can verify line by line.